Two latency figures for the same service don't match. A developer at a weather-app company sees quick responses in her prompt-vetting server's own handler logs, while the trial call launched from claude.ai displays a larger number.

The figures cover different spans. She is using **Test connection** in Inference hooks, the Claude Enterprise feature that waits for an AI security server's allow or deny verdict before Claude processes an item. On success, the test shows the round-trip time that Anthropic measured for that single request. The request travels on a new connection, so the connection handshake is counted in the total.

The number is one sample and not an average. When she sets **Prompt verdict timeout (ms)**, which accepts 1 to 10,000ms and defaults to 5,000ms, the right choice is the lowest value her server can reliably meet, because that budget covers the entire exchange.